A developer at a catering company is updating the connection between Claude and the kitchen's ordering tools. With old and new containers both running, she makes a test call, sees nothing in the new proxy's log, and suspects a fault. A minute later a colleague's request appears there.

This fits how the no-gap method works for a Claude Enterprise MCP tunnel on a single Docker Compose host. The method runs a second Compose project beside the first. From the moment the new tunnel client connects, either project can take a member's call, so her test may have gone to the old project, and real requests can already reach the new one.

For that reason she keeps making tool calls from Claude until the new project's proxy log shows `request completed` with status `200` or `202`. With `NEW` holding the new project's name, she reads that log with `docker compose -p "${NEW:?}" logs mcp-proxy`.